Helen administers an agent platform used by several departments. A surprising ticket appeared over the weekend, and she wants to see what each agent is watching and which actions happened because something arrived from outside. Asking every server operator for a list would take days.

With the Model Context Protocol (MCP) Events extension, described in SEP-3415 (created 2026-10-05), she can look on the client side instead. The client owns all subscription state, so an enterprise agent runtime can inspect the client SDK's subscription registry, the record of what has been subscribed to, and log all event-triggered actions.

SEP-3415 does not mandate specific governance mechanisms. It is designed to enable them, which means the audit trail is something the runtime builds. Helen needs her runtime to read that registry and to write the log of actions that events trigger.